Hybrid search is a retrieval strategy for RAG (retrieval-augmented generation) pipelines taught in the Claude Academy course "Claude with Amazon Bedrock". It sends the user's question through two systems in parallel: semantic search, which uses embeddings, and lexical search, which matches exact keywords. The two sets of results are then merged, which gives better overall relevance. A question about the incident ID "INC-2023-Q4-011", for example, runs through both searches before their results are combined.